**Environment settings copied from a laptop**

Before submitting two MCP servers to the Claude plugin directory, a platform engineer named Ingrid copies in the environment settings from her laptop: a custom `PATH`, a `NODE_OPTIONS` value for the JavaScript server, and `PYTHONPATH` for the Python one.

Her organization has Verified status, so its plugins can run npm or PyPI packages, and she pins both servers with lockfiles: `npx` with `package-lock.json` for one, and `uv run` with `uv.lock` for the other. Both lockfile forms restrict the server's `env`, which holds its environment variables. It must not contain `PATH`, nor any variable whose name starts with one of these prefixes:

- `NODE_`
- `NPM_CONFIG_`
- `BUN_`
- `UV_`
- `PYTHON`

All three of Ingrid's settings fall under the rule, so she deletes them from each server's `env` before validating.